**Q: Before I ask our GitHub admin to install anything: what do Claude Code contribution metrics actually add, and how do they know Claude Code was involved?**

Enabling contribution metrics (public beta, for Team and Enterprise organizations on GitHub Cloud) adds three metrics to the Claude Code analytics dashboard:

- **Pull requests merged**: total PRs merged with and without Claude Code assistance, for the organization and per user.
- **Lines of code committed**: total lines committed with and without Claude Code assistance, again at both levels.
- **Pull requests opened per user**: individual PR activity across your team.

The data comes from correlating Claude Code session activity with GitHub commits and pull requests. Console users and organizations with zero data retention (ZDR) enabled for Claude Code can't use the feature.